A developer at a software vendor is adding the company's internal handbook server to claude.ai. The form asks for a URL, and the only address she knows is the internal one used inside the company network.

For a Claude Enterprise MCP tunnel, which connects a private Model Context Protocol (MCP) server to claude.ai, the connector URL is assembled from parts. Every tunnel has a tunnel domain, for example `abc123.tunnel.anthropic.com`. The tunnel stack running in the company network holds one route per MCP server, and each route points to that server's internal HTTP or HTTPS URL. The name she chooses for the route becomes a subdomain of the tunnel domain, and the server's path follows. A route named `docs` for a server with the path `/mcp` gives:

```
https://docs.abc123.tunnel.anthropic.com/mcp
```

The internal address goes in the route, and this URL goes in the connector.